**Q: I learned the MCP proposal workflow from SEP-1850. Does SEP-3398 throw it out and rewrite the older SEPs?**

Much of that workflow is retained. SEP-3398, the Model Context Protocol release-cycle proposal accepted 2026-10-14, updates the sponsorship and scheduling portions of SEP-1850. It keeps canonical upstream pull requests, PR-based numbering, sponsor-managed statuses and the existing finalization requirements. Final SEPs stay as historical records: adopting the process updates the current contributor guidance and leaves those records unedited. Existing upstream SEP pull requests also remain valid with their numbers, discussions and completed decisions, though they need sponsorship from a Working Group or the Core Maintainer group before their next formal review.